**Q: I'm about to roll out Claude Desktop v6.28899.2 to a team with long SSH sessions running. Can they leave them going through the update?**

Check `userPluginMarketplacesEnabled` first. In third-party deployments where that setting was off, the v6.28899.2 update (2026-11-19) affected SSH sessions left running through it: Claude's questions and prompts in those sessions went unanswered.

Reconnecting had a cost as well. When someone opened or messaged one of those sessions, Claude Code restarted, and any tool call in progress was lost along with the background shells. If your deployment has the setting off, have people let their work finish before their computers take the update.